**Decision guide: what to do with each block ahead of a `fallback` block**

Use this guide for a Claude API request that enables Resumable Messages (beta, header `resumption-2026-10-08`) after a second model has taken over a refused turn. The takeover can come from a retry on another model or from server-side fallback. In both cases, walk through the refusing model's blocks that precede the `fallback` block and ask three questions.

**Should it be sent back?** If the block is complete, the answer is always yes. Return it on later requests exactly as the API delivered it, whatever the next two answers turn out to be.

**Did the second model see it?** For text from the refused output, check what follows. A later tool result makes the text visible to the second model. Without one, the second model never read it.

**Should it be executed?** A tool call with no result that comes before a `fallback` block in the same `assistant` message is skipped by the API. Leave it unexecuted.

| Complete block before `fallback` | What happens to it | Application action |
| --- | --- | --- |
| Text with a tool result after it | The second model sees it | Send it back unchanged |
| Text with no tool result after it | Unseen, and started again after the `fallback` block | Send it back unchanged, and hide the earlier copy on screen |
| Tool call with no result, in the same `assistant` message | The API skips it | Send it back unchanged, and don't run it |

Two shortcuts break these rules. Deleting a skipped call to tidy the history removes a complete block that must be returned. Running the call to supply its missing result executes something that the API has skipped.

Incomplete blocks fall outside the table: remove them from the display.